List users, Create users, Get user summary and Bulk update features for users are four Zoom Users endpoints whose granular OAuth scopes come only with an `:admin` or `:master` suffix. Their base scopes are `user:read:list_users`, `user:write:user`, `user:read:summary` and `user:write:feature`. The scopes reference in the partner-built Zoom plugin for Claude (anthropics/knowledge-work-plugins) shows no unsuffixed form for any of them.